**Q: Does Moody's Credit MCP only help with single companies? I figured broader market views were outside its scope.**

Broader views are within its listed scope. Market analysis is one of the six uses on the Claude marketplace listing for Moody's Credit MCP, described as analyzing sector trends and credit risk signals to assess broader market conditions. Investors have a listed use too: for investment research, Moody's Credit MCP provides data-driven assessments to evaluate relative value and risk. Someone weighing relative value would be doing investment research in the listing's terms, and someone studying trends across a sector would be doing market analysis.